**Counting the endpoints of the Claude Skills API**

The Claude Skills API has eight endpoints, and every one of them sits under `/v1/skills`. Half act on skills: CreateSkill, ListSkills, GetSkill and DeleteSkill. The remaining four act on the versions that belong to a skill: CreateVersion, ListVersions, GetVersion and DeleteVersion. Each group therefore offers a create, a list, a get and a delete operation. The API is out of beta, so its requests need no `anthropic-beta` header.